**Postmortem: table outlines drawn too far up and to the left (Python)**

*Impact.* An overlay tool drew table corners from Claude, on a standard-resolution-tier model, in the wrong place on 1075x1520 A4 scans. A few corners near the margin also landed off the page after the first fix.

*Cause.* The tool divided Claude's pixels by the scan's own size. Claude had resized each scan to 924x1307, and its coordinates refer to that smaller image, so a corner returned at (462, 653.5) was drawn at those same pixels on the larger original.

*Fix.* Normalization now divides by the resized size. The caller passes the dimensions of the uploaded file as `original_width` and `original_height`, and the helper works out the resized ones itself:

```python
import math

def count_image_tokens(width, height):
    return math.ceil(width / 28) * math.ceil(height / 28)

def resized_size(width, height, max_edge=1568, max_tokens=1568):
    def fits(w, h):
        return (math.ceil(w / 28) * 28 <= max_edge
                and math.ceil(h / 28) * 28 <= max_edge
                and count_image_tokens(w, h) <= max_tokens)
    if fits(width, height):
        return (width, height)
    if height > width:
        resized_h, resized_w = resized_size(height, width, max_edge, max_tokens)
        return (resized_w, resized_h)
    aspect_ratio = width / height
    lo, hi = 1, width
    while lo + 1 < hi:
        mid = (lo + hi) // 2
        if fits(mid, max(round(mid / aspect_ratio), 1)):
            lo = mid
        else:
            hi = mid
    return (lo, max(round(lo / aspect_ratio), 1))

def to_relative_coordinates(x, y, original_width, original_height,
                            max_edge=1568, max_tokens=1568):
    resized_w, resized_h = resized_size(
        original_width, original_height, max_edge, max_tokens
    )
    return (x / resized_w, y / resized_h)

rel_x, rel_y = to_relative_coordinates(462, 653.5, 1075, 1520)
print((rel_x * 1075, rel_y * 1520))  # (537.5, 760.0)
```

The corner now lands at (537.5, 760.0) on the scan.

*Second fix.* The off-page corners came from points that Claude placed slightly outside the image. Each point is now clamped to the resized width and height first, for example `x = min(max(x, 0), 924)` and `y = min(max(y, 0), 1307)` for these scans, so that rescaling cannot carry it beyond the original's edges.